**Design note: building a team's competitive analysis on /competitive-brief in Claude Cowork**

*Goal.* The product team wants competitor comparisons that follow its own practices each time, without rebuilding the method for every run.

*Base.* We start from the Product Management plugin for Claude Cowork. The plugin is meant for feature specs, roadmap planning, user research synthesis, stakeholder updates and keeping up with the competitive landscape. It ships with `/competitive-brief` and other market-analysis skills, and these already have the structure to build a matrix and score gaps. `/competitive-brief` creates a competitive analysis brief, and its subject can be one competitor, several competitors or a feature area.

*System access.* Claude is more powerful when it works directly with our systems. We add one connector per tool that we want Claude to use, and we control the permissions and access.

*Customization.* A plugin skill is a starting point, not a finished method. There are two routes to a version that reflects our expertise. One is to edit `/competitive-brief` with feedback after a run. The other is to save a completed task as a skill of our own. A single request offers both:

```
Make what we've done in this task so far into a skill, or edit the /competitive-brief skill with my feedback.
```

*Expected effort.* Customizing takes a few minutes of conversation with Claude. From then on, the skill runs with our standards.